**I was about to write a serializer so that I can save Claude responses as JSON or YAML in Ruby. Is anything built in?**

Skip the serializer. Every parameter and response object in the Anthropic Ruby SDK inherits from `Anthropic::Internal::Type::BaseModel`, which supplies helpers such as `#to_json`, `#to_yaml`, `#to_h`, and `#deep_to_h`.

```ruby
anthropic = Anthropic::Client.new
batch = anthropic.messages.batches.list(limit: 20).data[0]
puts(batch.to_json)
puts(batch.to_yaml)
```

That base class brings two more conveniences. Equality is structural, so if two API calls return the same values, comparing the responses with `==` returns true. Pretty-printing works on instances and on the classes themselves.